Two short lines appeared in the terminal and then the prompt came back. The developer of a birdwatching-log app expected something like "success" after checking her database copy, and she isn't sure whether it worked.

On Docker Compose, the test load of a self-hosted Claude Managed Agents backup has succeeded when it prints these lines with no error after them:

```
DROP DATABASE
CREATE DATABASE
```

Both lines refer to the second database, `${POSTGRES_DB}_restored`, which the test command drops if it exists and then creates before `pg_restore` loads the decrypted backup. Her output matches, so the backup passes.

Had an error followed, she would fix its cause and run the same command again. The command begins with `DROP DATABASE IF EXISTS`, so it recreates the second database on each run.